**Worked example: from a sub-transaction group to a named TRES Finance rollup rule**

Suppose the `tres-rollup-rules` skill in the TRES Finance plugin for Claude Code finds a group of 300 ETH outflow fee sub-transactions on a wallet called EVM Exec Wallet 1. A rollup rule would consolidate them into one entry per interval.

*Filters.* Wallet, asset key, platform and direction, plus `fees: ONLY`, already describe this group. The skill holds that these fields fully define most rules, and it adds methodIds, amount bounds, a counterparty or `subtxType` only to sharpen a heterogeneous group. Assume this group is uniform, so nothing is added.

*Interval.* DAY is for groups above roughly 500 sub-transactions. At 300, this rule gets MONTH.

*Name.* The first choice is the organization's own convention, inferred from its Active and Pending rule names: the separator, field order, casing and notation for direction, fees and interval. Without a clear pattern, the default applies:

```
<wallet name> - <asset symbol> - <direction> <fees label> (<interval>)
```

| Setting | Fees label |
|---|---|
| `fees: ONLY` | `fees` |
| `fees: INCLUDE` | `include fees` |
| `fees: EXCLUDE` | `exclude fees` |

The result is `EVM Exec Wallet 1 - ETH - outflow fees (monthly)`. Had a single discriminating filter, such as a known method, defined the rule, it would be folded into the name, as in `… - LP exits (daily)`.

The name has to be human-readable and unique within the proposal set, and the same string goes into the HTML report, the proposal table and the `name` field of the create mutation.